A team running Claude Code in containers may want its OpenTelemetry data to show which machine runs each container. Turning on `OTEL_RESOURCE_INCLUDE_HOST=1` (v2.1.326 or later) doesn't provide that, since the host attributes `host.name` and `host.id` refer to wherever Claude Code executes, and in a container the reported host name is the container's. The name of the machine underneath has to be declared by you, and the variable for that is `OTEL_RESOURCE_ATTRIBUTES`.